# Clearing slow queries before a new release starts

An online retailer runs product-description agents on self-hosted Claude Managed Agents in Kubernetes. An analyst there often leaves heavy reporting queries open against the deployment's database, and the platform engineer wonders whether that matters on upgrade night.

It can hold up the whole switch. When a new release starts, it first migrates the database and only then starts the server. A migration is a change to the database schema, and it can't be undone. A long-running query can block it, and so can a long-running transaction.

On Kubernetes, the first step in starting the new release is therefore a check inside the database: `pg_stat_activity` should show no long-running query or transaction. The engineer does this after the backup and before running `helm upgrade` on the server chart. A patch release, where only the third version number changes, has no migration.